Opus Growth, a Claude marketplace plugin for managing ads by chatting with AI, lists some tools that stand apart from its per-platform create, edit and read tools such as `google_ads_create`. Five names on its listing do not follow that pattern:

```
account_snapshot
fetch
ga4_link_google_ads
get_connection_status
get_report
```